A team lead at an insurance broker has Claude generating dashboards from Python and wants to log how much each run consumes. So far she has been guessing from the length of her prompts.

No guessing is needed, because the response reports the counts. The Claude Cookbook notebook "Claude Skills for financial applications" (October 15, 2025) reads the token usage of a Skills request from `response.usage.input_tokens` and `response.usage.output_tokens`. The `response` object is what the Anthropic Python SDK returns from the beta call `client.beta.messages.create`, which the notebook runs with `claude-sonnet-5-5`.

```python
print(
    f"Token Usage: {response.usage.input_tokens} in, "
    f"{response.usage.output_tokens} out"
)
```

The notebook places this kind of print inside its own helper function, `create_skills_message`, behind an argument named `show_token_usage` that defaults to `True`. The team lead can follow that pattern and pass `False` for runs where she does not want the line printed.